**Q: New to this! I got the Rust MCP client running and it keeps showing "Query:". How do I get out, and what if I hit Enter on a blank line?**

Type `quit` to leave. That prompt comes from the `chat_loop` method of the Rust client in the Model Context Protocol (MCP) "Build an MCP client" tutorial. The match ignores case, so `QUIT` and `Quit` work too. Closing standard input also ends the loop, because `read_line` returns 0 at end of file (EOF). A blank line is skipped and the `Query: ` prompt returns.

```rust
if stdin.read_line(&mut input).await? == 0 {
    break; // EOF
}

let query = input.trim();
if query.eq_ignore_ascii_case("quit") {
    break;
}
if query.is_empty() {
    continue;
}
```

Input is trimmed first, so a line containing only spaces counts as empty.